**Single-shot `query()` and error results (Claude Agent SDK)**

A single-shot `query()` call yields its error result message first and then raises in Python or throws in TypeScript. This is intentional. Wrapping the message loop in a try block lets a script exit cleanly when a limit such as `max_turns` is hit. Connection or process failures behave differently: they yield no result message and surface only as the exception.

```python
import asyncio
from claude_agent_sdk import query, ClaudeAgentOptions, ResultMessage


async def run_agent():
    try:
        async for message in query(
            prompt="Find and fix the bug causing test failures in the auth module",
            options=ClaudeAgentOptions(max_turns=30),
        ):
            if isinstance(message, ResultMessage):
                print(message.subtype)
    except Exception as error:
        print(f"Session ended with an error: {error}")


asyncio.run(run_agent())
```